**Q: I forked a session in the Claude Agent SDK. How do I get back to the thread I started from, and how can I tell the fork left it alone?**

Call `query()` with only `resume` set to the original session ID and leave the fork option off.

```python
options=ClaudeAgentOptions(resume=session_id)
```

```typescript
options: { resume: sessionId }
```

The first form is Python and the second is TypeScript. Either one continues the original conversation from where it stood.

Two observations confirm the fork didn't modify the original history. First, the ID you captured from the fork differs from the original ID. Second, the resumed original carries on as before. If the original discussed JWT and the fork explored OAuth2, the prompt "Continue with the JWT approach" should pick up the JWT thread.